A subtitle-timing tool has a "keep going" button for replies that run out of room. One reply from Claude Opus 4.7 stopped while it was still reasoning, before any subtitles appeared. The button resent the conversation with that partial reply as the final item and got a 400 error.

The partial reply consisted of a thinking block that `max_tokens`, the output limit, had cut off. The Claude API rejects any request that ends with a thinking block. Being cut off isn't the fault: the same block is accepted once a `user` message comes after it. So the button should add one, as in this Python:

```python
messages.append({"role": "assistant", "content": content})
messages.append({"role": "user", "content": "Please continue with the subtitles."})
```

Here `content` is the interrupted response's content, left unchanged. The thinking block stays in the assistant message, since placing it in the `user` message is also a 400 error.